Cora, a Claude Marketplace plugin for working with a company's customer data, supports taking action in addition to answering queries. Its listing names the actions in one sentence: "Update your CRM, send email and Slack, and assign tasks." A user who has connected Cora to Claude can therefore change records in the CRM (customer relationship management system), message people by email or Slack, and hand out tasks.